A new sales engineer inherits an account whose history is scattered across several Atlassian apps, including a recorded video from his predecessor. He asks a colleague which of Claude's tools reach beyond tickets and wiki pages.

His colleague points to the Atlassian connector's listing in the Claude marketplace. The connector, Atlassian's Rovo MCP Server, is built on Teamwork Graph, which the listing calls Atlassian's "open, interoperable" foundation. Three listed tools carry its name:

```
getTeamworkGraphContext
getTeamworkGraphObject
addTeamworkGraphContext
```

The listing also includes a tool named search, and getLoomVideo for Loom, the one that fits the predecessor's recording. Teamwork Graph, Rovo Search and Loom tools all belong to the core set that Claude sees directly. Each call uses the sales engineer's existing Atlassian permissions.